**Total beginner question: I subscribed to Claude Models on Google Cloud (Anthropic managed). What kinds of things did I get access to?**

The offering is the Claude API, run by Anthropic and reached through your Google Cloud project. Its features come in four groups:

* **Messages API features:** model capabilities, tools, context management, files and skills
* **Claude Managed Agents:** agents, sessions, sandboxes and scheduled deployments
* **Claude Code:** usable with your Google Cloud project
* **Administration and compliance:** workspaces, user profiles, reporting and compliance APIs, encryption keys and data handling options

The Models API is available as well. Unsupported features have their own "Features not supported" list. When something you need isn't listed anywhere, your Anthropic account representative can tell you whether it's available.